**Design note: what varies and what stays fixed across workers**

In the orchestrator-workers pattern, an orchestrator LLM analyzes a task and writes subtask definitions at runtime, and worker LLMs each execute one definition. The Claude Cookbook's Python tutorial from December 19, 2024 encodes each definition as XML with a type and a description. Its orchestrator prompt asks for 2-3 approaches and shows this shape as guidance:

```
<task>
<type>formal</type>
<description>Write a precise, technical version that emphasizes specifications</description>
</task>
```

The example types in that prompt are `formal` and `conversational`. In the sample run, asked for an eco-friendly water bottle description, the orchestrator chose three types of its own, and the results printed as Approach 1: TECHNICAL-SPECIFICATIONS, Approach 2: LIFESTYLE-EMOTIONAL and Approach 3: BENEFIT-PRACTICAL. Every output tracked the type and description assigned to it.

**Fixed inputs.** All workers shared one prompt template and one original task.

**Variable inputs.** The task type and task description were the only differences between worker calls.

**Observed effect.** Those two fields were enough to change the shape of the writing completely in the sample run. The first result was a lengthy, heavily structured specification sheet, the second a brief emotional narrative, and the third a benefits pitch broken into headed sections.

**Consequence of independent calls.** Each worker receives the original task and its own subtask, and the implementation has no final synthesis stage; it returns the results next to one another. Nothing therefore aligned the facts across versions. Two of them described 18/8 stainless steel, while the lifestyle piece described 100% recycled ocean-bound plastic.

**Cost.** The design needs N+1 LLM calls, one for the orchestrator and one for each of N workers, and this implementation runs the workers sequentially. When subtasks are always the same, pre-defined parallelization is the simpler choice.